A nightly job at an architecture practice fetches staff conversations with Claude into a project library by polling the Compliance API. The developer would prefer that transcripts arrive by themselves, as people work.

Inference hooks offer that push-based alternative for Claude Enterprise organizations. With the Compliance API, the practice calls Anthropic after the fact. With hooks, Anthropic calls the practice: each governed prompt triggers an HTTPS `POST` carrying the conversation transcript to the organization's AI security server, before inference runs.

An archiver is a server that never objects. It saves each transcript on arrival and returns the same verdict every time:

```json
{"action": "allow"}
```

The reply still has to come within the verdict timeout, 5 seconds by default, or the organization's failure handling setting decides whether the request is blocked or proceeds uninspected. System prompts are never in what arrives.